Reviewing plugins for her team's marketplace, Chiara reads every MCP (Model Context Protocol) server definition by eye. Authors put them in different places, and she worries about overlooking one.

Claude Code's `claude plugin validate` command inspects these entries along with the manifest. It checks each MCP server entry that a plugin declares in any of three locations: the `.mcp.json` file, a `.json` file that the manifest's `mcpServers` key names, or inline in `plugin.json` itself. One run against the plugin directory covers them:

```bash
claude plugin validate ./my-plugin
```

These MCP checks require Claude Code v2.1.281 or later, so Chiara should confirm that the machine doing the review runs such a version. The findings include errors, such as a remote `url` that isn't a valid absolute URL, and warnings, such as a header value that looks like a literal credential.